**Q: When does `call-list` write a follow-up email, and what's in it?**

A: The `call-list` skill in Anthropic's Small Business plugin drafts a brief follow-up for any lead that has an unanswered email older than 3 days. The draft is a "Re:" reply to the existing thread and uses this template:

```
Subject: Re: {thread subject}

Hi {first name},

{One sentence referencing prior conversation}. {One sentence with a clear next step or question}.

{Sign-off}
```

Its body is two sentences long. The first refers back to the prior conversation, and the second gives a clear next step or asks a question. These messages are drafts only: the skill presents them for the owner's approval and never sends emails automatically.